How long does a transcript from an agent session last in Claude Managed Agents (beta)? It stays until it is deleted, because sessions are stateful resources. Managed Agents and its vault feature for per-user credentials are not eligible for the arrangement known as zero data retention, or ZDR. Self-hosted Managed Agents under Legacy ZDR is the only case excepted from that ineligibility.